**Q: Perplexity Computer plugin for Claude: which tools does it expose? Exact names, please.**

The Claude marketplace listing for the Perplexity Computer plugin names four tools:

- `create_asset_download`
- `import-claude-dashboard-from-url`
- `list_thread_assets`
- `read_thread`

The spelling is not uniform: `import-claude-dashboard-from-url` uses hyphens, while the other three names use underscores. For context, the plugin hands off Claude dashboards to Perplexity Computer, which rebuilds each one in a new thread. From Claude, you can then read that thread's status and messages, see the files that Perplexity Computer produced, and get download links for those files.